**Does the wait tool accept `cache_control`? What else can I set on it?**

Yes, `cache_control` is optional there and works as on any tool. The Claude API wait tool, which lets Claude wait for the result of an async tool call, has four fields in its entry. Two are fixed: `type` is always `wait_20261101` and `name` is always `wait`. The other two are optional: `cache_control` and `max_wait_seconds`.

`max_wait_seconds` is the longest that one wait can last, given as an integer number of seconds from `1` to `86400`. The API tells Claude the value but doesn't enforce it, so your application applies the limit. A 30-minute cap looks like this:

```json
{ "type": "wait_20261101", "name": "wait", "max_wait_seconds": 1800 }
```